**My understanding is that the Patlytics connector can show both our team's Workspace patents and my Patent Vault. Is that right?**

That's correct. The Patlytics connector for Claude can list your organization's Workspace patents, and it can also list your Patent Vault. These listings are how you pull your own organization's saved patents into the assistant. They are read-only, like every tool in the connector. What comes back is scoped to your organization, since each member signs in with their own Patlytics account.